Where Claude's commits land on GitHub depends on the kind of thread that triggered it. An open PR receives pushes straight onto its existing branch every time. An issue always gets a fresh branch, and so does a closed PR, whose original branch is no longer active. These three cases make up the branch handling of Claude Code Action, from the anthropics/claude-code-action repository.